**Q: New to this. When I update someone's role in a Claude workspace via the API, how does it know which person and which workspace I mean?**

Both are identified in the URL. The Claude API's Update Workspace Member endpoint, a beta organization endpoint that changes a User's workspace role, takes two path parameters, and each one is a string. The first, `workspace_id`, is the ID of the Workspace. The second, `user_id`, is the ID of the User. They slot into the path `/v1/organizations/workspaces/{workspace_id}/members/{user_id}`, which you call with POST. A Workspace ID looks like `wrkspc_01AbCdEfGhJkLmNpQrStUvWx`, and a User ID looks like `user_01WxYzAbCdEfGhJkMnPqRsTu`. The JSON body is where the new role goes, under `workspace_role`.